**What does Deloitte check when a model writes a business analysis?**

Three things. Deloitte asks of each analysis:

- Are the calculations right?
- Is it clear what the evidence shows and what the model assumed?
- Does the analysis support the recommendation?

The work being tested is a regular part of consulting: analyzing a business problem and recommending what to do. Deloitte uses these questions as the quality bar when it searches for the lowest effort setting (the amount of reasoning a model does before answering) that reliably meets it. Claude Opus 5.5 met the standard at low effort on many of the tasks Deloitte tested, a finding stated for many of the tasks and not for all of them.